"Model Context Protocol" (MCP) is a module of the Claude Academy course "Claude with Google Cloud's Vertex AI". Its lessons cover MCP clients, project setup, defining tools with MCP, the server inspector and implementing a client. They go on to defining and accessing resources, defining prompts, and using prompts in the client. An MCP review follows, and the module ends with a 5-minute quiz, the seventh of the course's nine quizzes.